The “Admin access needed” notice in Claude Platform's Verification Portal leads to two checks before a cloud account can be linked. First, see whether you're signed in to the organization you mean to link from; if not, open the portal in the correct one. Second, look at your role. Holding a role that can link accounts means you click **Try again**, and lacking one means you ask a person with that role to do the linking.